**Q: First time using Claude Sonnet 5.6. I care about speed, so should I just begin at the cheapest effort setting?**

Begin at `medium` instead. Effort controls how many tokens Claude spends on a response, and Claude Sonnet 5.6, positioned as the best combination of speed and intelligence, supports all five levels: `low`, `medium`, `high`, `xhigh` and `max`. `medium` is its default; set it explicitly with `output_config.effort` in the Messages API, then test other levels on your own tasks. The cheapest level has a specific cost. At `low`, Claude Sonnet 5.6 uses fewer tokens but also checks its work less, so look for that effect in your tests before adopting it.